Leila, a site reliability engineer, starts Claude Code in a shared directory that she can read but can't write to. She wants to restrict Claude's shell commands before it inspects some scripts, yet her change doesn't save.

Bash sandboxing is the feature she is configuring: it limits where Claude's shell commands can write and which hosts they can reach. The `/sandbox` command shows `Sandbox settings not changed`, so Claude Code failed to save the change to `.claude/settings.local.json`. The reason in her message doesn't start with `Invalid JSON syntax in settings file`, which would call for fixing the JSON in that file.

For any other reason, Leila has two options:

* Restart Claude Code in a folder she can write to.
* Set the `sandbox` keys in `~/.claude/settings.json`.

Since she needs to keep working in the shared directory, she chooses the second.